**I'm new to this. If security people are finding issues and developers are fixing them, where in Checkmarx do both groups see what state everything is in?**

Both groups look in Checkmarx One. It provides the unified view for the Checkmarx application security platform, tracking the status of findings, of triage (ranking findings by risk), and of remediation (fixing them). Checkmarx's Claude Marketplace listing says this tracking means security and development teams are always looking at the same picture. A security engineer checking a finding's triage status and a developer checking its remediation status would both use Checkmarx One.